A cabinet shop's agent turns drawings into cut lists. It needs one folder of drawings and one output folder, but the developer mounted her entire home directory into the container and runs everything under her admin account. A helper MCP server that calculates board usage runs in the same container.

In a self-hosted Claude Managed Agents (beta) sandbox, tools execute with whatever permissions the process has. That sets the blast radius, the amount of damage one tool call can do. Custom tools and MCP servers served from the sandbox run with the permissions of the worker, the process that serves the session. The board calculator can therefore touch everything she mounted.

She should create a least-privilege process user and mount only the two folders. Isolating tool executions from one another inside the sandbox is also entirely her responsibility.